# Troubleshooting a deployment of the Claude Code HIPAA settings example

This guide matches symptoms to causes after `settings-hipaa.json`, from the anthropics/claude-code repository, has been deployed as `managed-settings.json`. Confirm versions first. The example requires Claude Code v2.1.285 or later, plus Claude Desktop v2.19675.0 or later where the Code tab or Cowork is used.

**Claude Code exits at startup for every claude.ai sign-in.** Look at `forceLoginOrgUUID`. It ships as a placeholder and has to be replaced with the organization's ID. The exits continue until the value matches.

**Claude Code doesn't start and the proxy values were never edited.** The placeholder `proxy.example.internal:8080` sits in four proxy variables, and leaving it there stops Claude Code from starting. Substitute the organization's proxy. With no proxy, remove those four lines and the two `NO_PROXY` lines.

**Claude Code exits at startup on native Windows or WSL1.** The cause is `sandbox.failIfUnavailable`, since the sandbox can't run there. Move the terminal to WSL2 and put the full file inside the distribution. For the Code tab and Cowork, place a copy with no `sandbox` block at `C:\Program Files\ClaudeCode\managed-settings.json`.

**Claude Code starts in a container, but every sandboxed command fails.** A `bwrap` error about mounting `/proc` appears in a container that lacks the privileges the sandbox needs, such as a dev container, as long as `sandbox.enableWeakerNestedSandbox` is `false`. Because of `allowUnsandboxedCommands: false`, no fallback exists. Startup usually succeeds there, so check a command. Read what the weaker mode gives up, then deploy a copy to those containers with `sandbox.enableWeakerNestedSandbox` set to `true`.